**Why allowing an SSH alias doesn't work in Claude Desktop**

A user may connect with an alias that `~/.ssh/config` on the device resolves to a different name. If an administrator allows only that alias, Claude Desktop keeps refusing the SSH remote session. The name that needs to be permitted is the resolved one, the `HostName` value for that host in the device's config file. Put that value in `sshHostAllowlist` to let the connection through.